**Q: I pasted our full LiteLLM endpoint, ending in `/v1/messages`, into the Claude for Excel gateway field, and I get a 404. Isn't the full path required?**

No, leave the path off. A 404 Not found in the Claude for M365 add-ins means the add-in could not reach the API path it expected. For an LLM gateway connection, the URL field takes only the base URL.

Correct:

```
https://litellm.example.com:4000
```

Incorrect:

```
https://litellm.example.com:4000/v1/messages
```

Should the problem remain after you trim the URL, check the gateway format. With `gateway_api_format: anthropic`, the gateway also has to answer `GET /v1/models`, and sign-in stops with an error when that call fails.